**Q: I thought effort only went low, medium, high. What values does the TypeScript Agent SDK really take?**

There are five. The `effort` option in the `Options` object for `query()` accepts `'low'`, `'medium'`, `'high'`, `'xhigh'` or `'max'`, so two values exist beyond the three you listed. The option's default is `undefined`.

```typescript
import { query } from "@anthropic-ai/claude-agent-sdk";

for await (const message of query({
  prompt: "Find the cause of this failing test",
  options: { effort: "xhigh" },
})) {
  console.log(message);
}
```

The setting controls how much effort Claude puts into its response, and it works with adaptive thinking to guide how deeply Claude thinks. Pass it as one of those exact strings.